Calling one ledger "preferred" or "the one most owners use" would rank it above its peers, so Anthropic's small-business plugin avoids both expressions when speaking of connectors in one category. Eight more are treated the same way: default, primary, takes precedence, alternate, alternative, lesser, backup path, and fallback when it is used as a vendor label. All ten appear under "Words to avoid between same-category connectors" in the plugin's connector neutrality rule.